Exam week brings a rush of students to a university's course-advising agent, and the developer wants a ceiling on how many clients can be attached to one server at a time.

For a self-hosted Claude Managed Agents server, that ceiling is `server.max_connections` (`CMA_SERVER__MAX_CONNECTIONS`). It caps the connections held open at once on `server.addr`, the address the server listens on. The default, `0`, means no limit.

```yaml
server:
  max_connections: 500
```

At the limit, a new connection waits until another one closes or its own client gives up. The number has to cover more than ordinary requests, because event streams, worker polls, and health probes all count toward it. A cap set too low is risky on Kubernetes, where the kubelet restarts a pod whose probes wait too long.